Data retention periods in Claude continue to count down while your encryption key is disabled, and requests that failed in that time are not retried when the key returns. Those are the two limits on reversing a disable or revocation of a customer-managed encryption key (CMEK). Subject to them, access to the protected data comes back once you re-enable the key or restore Anthropic's access.